Editors at a trade magazine have been pulling article drafts through Claude all afternoon, and the freshly started containers have now handled a test request. The developer is ready to retire the old set and asks what to shut down first.

For an MCP tunnel in Claude Enterprise, the no-gap Docker Compose change ends by stopping the first project's tunnel client and then removing that project. The final command begins like this, with the first project's name in `OLD`:

```bash
docker compose -p "${OLD:?}" stop tunnel-client && docker compose -p "${OLD:?}" down
```

A stopping tunnel client takes no new requests and gives open calls up to 60 seconds to end. The rest of the command records the new project's name in `.env`.

Run it only after the new project passes its test: its `mcp-proxy` log shows `request completed` with status `200` or `202`, and no tool call from Claude failed.